A brief API overload can end an agent loop at a bad moment: a test run that takes minutes is still in progress, and Claude hasn't received its outcome. This risk applies to async tools on the Claude Messages API, which let slow tool calls keep running between requests. The Anthropic Python SDK retries twice by default, too few to ride out such an overload. Give the loop 10 retries by setting `max_retries` when you create the client.

```python
client = anthropic.Anthropic(max_retries=10)  # default: 2
```